Months ago, a catering manager wrote instructions that teach Claude to format event quotes, uploaded them, and shared them with two colleagues. He rarely writes quotes now and is about to tidy them off his list.

What he uploaded is a skill, a directory of instructions, scripts, and resources that Claude loads when a task matches. In claude.ai and the Claude desktop app, removing a skill that you created or uploaded deletes it, and everyone you shared it with loses it too. His colleagues would no longer have the quote skill.

To keep a copy that he can upload again, he opens the skill, opens the menu at the top of its page, and selects **Download** before anything else. Only then does he select **Remove** or **Delete** from that menu, whichever it shows, and confirm in the dialog.